A junior developer named Ravi wants to try, in Python on his laptop, the examples that retry blocked Claude Fable 5 requests on Opus 4.8. He has an old copy of the Anthropic library and has been pasting his key straight into scripts.

The Claude Cookbook guide to classifier fallback and billing for Claude Fable 5, published June 9, 2026, installed the Anthropic Python SDK this way:

```bash
pip install -U "anthropic>=0.108.0"
```

The key does not go in the code. `Anthropic()` reads `ANTHROPIC_API_KEY` from the environment, so Ravi either adds it to a `.env` file or exports it in his shell before running the live examples. The guide's setup loads the `.env` file first:

```python
from dotenv import load_dotenv
from anthropic import Anthropic

load_dotenv()
client = Anthropic()

PRIMARY_MODEL = "claude-fable-5"
FALLBACK_MODEL = "claude-opus-4-8"
```